`{"type": "disabled"}` is the `async_tools` value that switches async tools off for a scheduled deployment in Claude Managed Agents (beta). A `null` does not work in this field and gets a 400 error, in contrast to `budget`, where `null` removes the per-run spending cap. Each session copies `async_tools` at the moment it starts, so the new value applies from the deployment's next run.